When estimating how much space tool result clearing will free, one category of tool call has to be excluded. Calls in this category are never cleared, their results survive even once the call is over, and their tokens keep occupying the prompt. The `clear_tool_uses_20250919` strategy also skips them when counting toward `keep` or toward a `trigger` in `tool_uses`. They are the async tool calls answered with `status: "running"`. This rule applies within context editing, a beta Claude API feature.